When software fails, a team needs to find out what happened and decide what to change. To keep software running reliably, the Claude-powered platform Tines 3B lets teams look into failures through execution history. Proposed repairs and improvements, submitted for review, come from two Tines 3B features named Autofix and Autotune.